**Q: In `batch_process_pdfs` from the anthropics/skills pdf reference, I assume both modes produce one combined output file for the whole folder?**

Only the `'merge'` operation does. In that mode the function, which uses pypdf, creates a single `PdfWriter`, opens each file with `PdfReader`, adds every page with `writer.add_page(page)`, and finally writes `batch_merged.pdf`. The `'extract_text'` operation produces one output per input. For each PDF it concatenates `page.extract_text()` across the pages, then writes the result as UTF-8 to a file of the same name with `.pdf` replaced by `.txt`. The core of the text branch, run once per file, is:

```python
reader = PdfReader(pdf_file)
text = ""
for page in reader.pages:
    text += page.extract_text()

output_file = pdf_file.replace('.pdf', '.txt')
with open(output_file, 'w', encoding='utf-8') as f:
    f.write(text)
```